A systems administrator has just had a rule generated for Claude Code and wants to understand the file well enough to check it himself. A simple rule in the hookify plugin (anthropics/claude-plugins-official) is a markdown file with YAML frontmatter, a settings block between `---` lines:

```markdown
---
name: {rule-name}
enabled: true
event: {bash|file|stop|prompt|all}
pattern: {regex pattern}
action: {warn|block}
---

{Message to show Claude when rule triggers}
```

There are five fields to read. `name` identifies the rule, and `enabled: true` turns it on. `event` is one of `bash`, `file`, `stop`, `prompt` or `all`. `pattern` is a regex, and `action` is either `warn` or `block`. The markdown body below the frontmatter is the message shown to Claude when the rule triggers.